**Deprecated forms in `managedMcpServers` entries**

`managedMcpServers` entries had several forms deprecated for third-party (3P) deployments in Claude Desktop v1.40609.0 (2026-08-27), accepted until October 7, 2026, 12:00 PM Pacific Time:

- `scopes` list: use `scope`.
- `transport: "builtin"` and `source`: remove them.
- `authorityHost`: use `azureCloud: "us-gov-high"` for a GCC High tenant.
- `oauth` as a number or string: use `true` or an `oauth` object.
- `oauth.scopes` or list-valued `oauth.scope`: use `oauth.scope` as one space-separated string.
- No `transport` on a non-built-in entry: add `"http"`, `"sse"` or `"stdio"`. A built-in Microsoft 365 or GitHub entry takes none.

After the cut-off, an invalid entry was to make that connector unavailable until rewritten.